"Just put a star at the end and move on," a teammate suggests when an astronomy newsletter's repository needs Claude for more than one kind of GitHub Actions event. The shortcut has conditions.

Workload Identity Federation (WIF) lets a run exchange its GitHub identity token for a short-lived Anthropic access token for the Claude API, and a federation rule selects the runs. The token's `sub` claim ends differently by event: `ref:...`, `environment:...` or `pull_request`. Loosening `subject_prefix` to `repo:your-org/your-repo:*` is appropriate only when one rule must match multiple event types from the same repository, and it should be paired with a `claims.ref` constraint:

```json
"match": {
  "subject_prefix": "repo:your-org/your-repo:*",
  "audience": "https://api.anthropic.com",
  "claims": {
    "repository_owner": "your-org",
    "ref": "refs/heads/main"
  }
}
```

If only pushes to main call Claude, the team keeps the narrower `repo:your-org/your-repo:ref:refs/heads/main`, staying as specific as the workload allows.